**What Claude Code does when the primary model is not found**

A primary model that could not be found used to make every request in a Claude Code session fail. Release 2.1.152, which also dropped the opt-in consent requirement for auto mode, changed that outcome for users who have configured an alternative: the session moves to that model and stays on it until the session ends. The alternative is the one set with `--fallback-model`.